Reviewing a pull request at a real-estate brokerage on Claude Enterprise, a senior developer sees that only the URL was changed in a usage query for one sales team. The query string still says `bucket_width` and `user_ids[]`, and a second query relies on getting daily buckets without asking.

The Usage and Cost Analytics API (beta; `/analytics/usage` and `/analytics/cost`) renames two parameters from the legacy Claude Enterprise reports:

| Legacy | New |
| --- | --- |
| `bucket_width` | `time_bucket_width`, same values |
| `user_ids[]` | `actor_ids[]`, same tagged `user_...` IDs |

The stored IDs need no conversion. The second query needs more care. Legacy `usage_report` and `cost_report` default `bucket_width` to `1d`, while `time_bucket_width` is optional and has no default, so omitting it gives whole-range totals. Daily rows require `time_bucket_width=1d`, along with `ending_at`.